pagesjaunes, a plugin in the Claude marketplace for finding French businesses, also shows details about those businesses. Its listing says users can check opening hours, reviews, photos, contact details and practical information in order to choose quickly. The listing further claims that the whole path, from the search to getting in touch, happens "without leaving the conversation" with Claude.